**Briefing for site owners: WebMCP Evaluator**

*What it claims to offer.* WebMCP Evaluator is a Claude marketplace plugin that reviews a web page's readiness for AI agents. Its listing says that the result is a build list, which it presents as going further than a free scan score.

*What happens to existing work.* A page may already register WebMCP tools. The plan covers these under the heading "Registered tools," and each one receives one of three marks. A tool is marked to be kept, to be renamed, or to have its description fixed.

*What agents must not receive.* The plan includes a "Do-not-expose list" of actions that agents must not be given. Payment and ordering are the named examples in the listing, along with "anything irreversible."

*How the plan reaches different readers.* The listing suggests two requests to make of Claude once a plan exists. An owner who does not want the full detail can be given a summary, which the user asks Claude to write from the plan. For implementation, Claude can be asked to convert the plan's recommended tools, meaning the tools it proposes adding to the page, into WebMCP registration code.

*What the plugin itself provides.* Three tools come with WebMCP Evaluator: `evaluate_webmcp`, `get_credits` and `reload_credits`.